**Our network forces outbound traffic through a proxy. Can I just build an `httpx.Client(proxy=...)` and hand it to the Anthropic Python SDK?**

No. A client from the `httpx` package should never be passed to the Anthropic Python SDK, which has been built on `httpx2` since version 1.0. A raw `httpx2.Client` isn't the right choice either. The SDK ships its own classes for customizing the HTTP layer: `DefaultHttpxClient` for synchronous code and `DefaultAsyncHttpxClient` for async code. Pass one of them as `http_client`. They keep the SDK's default timeouts and connection limits in place while you change what you need, such as the proxy:

```python
from anthropic import Anthropic, DefaultHttpxClient

client = Anthropic(
    http_client=DefaultHttpxClient(proxy="http://my.test.proxy.example.com"),
)
```